A bookkeeper has a stack of vendor bills that were paid in crypto, and she has just linked the first one to its blockchain transaction. She wonders whether she has to start the whole conversation over for the second bill.

She does not. The `tres-invoice-bill-matching` skill in the TRES Finance plugin for Claude Code is built as a loop. In its final step, Step 7, the skill tells Claude to ask "Match another transaction or invoice/bill? (y/n)".

On yes, the flow restarts from Step 2, where the next transaction or invoice/bill is identified. Step 1, the check that an ERP (Xero, QuickBooks Online or NetSuite) is connected, is skipped. That check happens once per session, and the cached ERP is kept. On no, the skill has Claude wrap up with "Done. Closed {n} item(s) this session."